After calling a tool on a Model Context Protocol (MCP) server, Kwame's desktop assistant received an identifier and the status `working` in place of the data it expected. He needs to know how to get from that identifier to an actual answer.

The server has created a task through the MCP Tasks extension, which handles long-running operations asynchronously, and the identifier is the `taskId`. Kwame's client should poll by calling `tasks/get` with that `taskId`, waiting between calls according to the `pollIntervalMs` value. Every response reports the task's current status.

Polling continues until the task reaches a terminal state: `completed`, `failed` or `cancelled`. A terminal state does not change once reached, and the `tasks/get` response at that point carries the final result or the error. If the status is `input_required`, the task is not finished, and the client must answer it through `tasks/update`.